**`SDKPromptSuggestionMessage` (Claude Agent SDK, TypeScript)**

`SDKPromptSuggestionMessage` contains the predicted next user prompt in its `suggestion` string. The TypeScript Agent SDK emits it after a turn when two conditions hold: `promptSuggestions` is enabled, and Claude Code generated a suggestion for that turn. Some turns get none, even with the setting enabled. Its `type` is `"prompt_suggestion"`.

```typescript
type SDKPromptSuggestionMessage = {
  type: "prompt_suggestion";
  suggestion: string;
  uuid: UUID;
  session_id: string;
};
```